**Do I need a try/catch around every tool just so that one bad lookup doesn't crash my Claude agent? I'm on the SDK tool runner.**

Not for that purpose. The beta tool runner in Anthropic's SDKs catches an exception thrown by a tool. By default it turns the failure into a tool result marked `is_error: true` and passes that to Claude, which can then respond appropriately.

What reaches Claude is short. The result holds the exception's message, and the Python SDK includes the exception's type along with it. The full stack trace is not part of the tool result. Since the message is what Claude has to work with, write exception messages that explain what went wrong, such as which lookup failed and why.